**Q: If I supply `tools` directly on a Claude Managed Agents session instead of editing the agent, does that skip the checks on my web domain lists?**

No. The `allowed_domains` and `blocked_domains` lists on `web_search` and `web_fetch` are validated on agent create and update, and also on session create and update requests that supply `tools`. An invalid list fails any of these requests with a 400 `invalid_request_error`.

The message identifies the offending entry by list name and zero-based index:

```
allowed_domains.0: IP addresses are not supported...
```

Here `allowed_domains` is the list and `0` is its first entry, which held an IP address. Because counting starts at zero, an index of `2` would point to the third entry. Correct that entry and resend the request.